**BAA signed, no Legacy ZDR. Which org gets Enterprise Frontier Safeguards, and where does PHI go?**

Use separate organizations for the two. For a company that has a Business Associate Agreement (BAA) with Anthropic and doesn't have Legacy Zero Data Retention (ZDR), Enterprise Frontier Safeguards (EFS, in beta) belongs in a Claude Platform organization where none of the workspaces contain protected health information (PHI).

Workloads with PHI run in a different organization, with HIPAA readiness turned on. Putting both in one organization and dividing them by workspace doesn't satisfy the requirement, since the EFS organization must have no PHI in any workspace.